Youth soccer practices have a name, a time range, a list of parent emails and sometimes a repeat pattern. A league app's developer squeezed all of that into one string argument called `details` and now splits it apart with regular expressions.

A Claude API tool does not need a flat string. Its `input_schema`, the JSON Schema describing the arguments, can hold nested objects, arrays and optional fields. The `create_calendar_event` tool from Claude Platform's agent tutorial fits the practices:

```python
input_schema = {
    "type": "object",
    "properties": {
        "title": {"type": "string"},
        "start": {"type": "string", "format": "date-time"},
        "end": {"type": "string", "format": "date-time"},
        "attendees": {"type": "array", "items": {"type": "string", "format": "email"}},
        "recurrence": {
            "type": "object",
            "properties": {
                "frequency": {"enum": ["daily", "weekly", "monthly"]},
                "count": {"type": "integer", "minimum": 1},
            },
        },
    },
    "required": ["title", "start", "end"],
}
```

Only `title`, `start` and `end` are required. A one-off scrimmage can leave out `recurrence`, while a season of practices uses `weekly` with a `count` of at least 1.